# Design note: an activity table fed by Claude API beta webhooks

**Goal.** Store one row per event for vaults, memory stores and user profiles, taken from the Claude API's beta webhooks.

**Scope.** The union type `BetaWebhookEventData` has 51 possible object types, among them `BetaWebhookSessionCreatedEventData`, `BetaWebhookSessionPendingEventData` and `BetaWebhookSessionRunningEventData`. This table accepts nine of the 51, and the writer skips every other `type`.

**Vaults.** `BetaWebhookVaultCreatedEventData`, `BetaWebhookVaultArchivedEventData` and `BetaWebhookVaultDeletedEventData` arrive as `vault.created`, `vault.archived` and `vault.deleted`. The resource column takes `vault_id`, the vault that triggered the event.

**Memory stores.** The same three verbs apply: `memory_store.created` is `BetaWebhookMemoryStoreCreatedEventData`, `memory_store.archived` is `BetaWebhookMemoryStoreArchivedEventData`, and `memory_store.deleted` is `BetaWebhookMemoryStoreDeletedEventData`. The resource column takes `memory_store_id`. Vault and memory store objects both include `organization_id`, `workspace_id` and `id`.

**User profiles.** `BetaWebhookUserProfileProgramStatusUpdatedEventData` arrives as `user_profile.program_status_updated`, and its `user_profile_id` names the profile that triggered it. Two more types report an enforcement action on a profile: `BetaWebhookUserProfileEnforcementActionOpenedEventData` (`user_profile.enforcement_action_opened`) and `BetaWebhookUserProfileEnforcementActionResolvedEventData` (`user_profile.enforcement_action_resolved`). They carry `user_profile_id` plus `enforcement_action_id`, an `enac_...` ID. All three have `organization_id` and `id`, and none has `workspace_id`.

**Resulting columns.**

| Column | Required? | Reason |
|---|---|---|
| `type` | Yes | Present on all nine |
| `organization_id` | Yes | Present on all nine |
| `workspace_id` | No | Absent from user profile events |
| resource ID | Yes | Filled from the resource-named field |
| `enforcement_action_id` | No | Present on two types; links an opening to its resolution |

**Rejected option.** Filling the resource column from `id` was dropped because that field is deprecated.